**Thinking of deleting the `secret_store` section so our self-hosted Claude Managed Agents server goes back to keeping vault credential secrets in its database. Harmless?**

It isn't harmless. With a secret manager configured, the database holds only a reference to each secret. Remove the section, and the server can no longer find the secrets that it wrote earlier.

The same thing happens if you edit `type`, `prefix`, `region`, `project`, `vault_url`, `mount` or `namespace` (those last two are optional HashiCorp Vault settings), or if you point `address` at another Vault. Putting the old values back is the only way the server finds those secrets again, so treat these settings as a one-time decision.